To find out which Claude Code sessions were deleted in an organization, read the Compliance API activity feed with `GET /v1/compliance/activities`. A session is a single coding interaction with Claude, and the record of its removal carries the session's ID, such as "cse_01HX...", in `session_id`. Look for entries whose type is `ccr_session_deleted`.